A key limited to one workspace, such as a workspace key, can't be used to read or set Claude rate limits programmatically. Suitable credentials are an organization-scoped personal or service account key (which acts with its user's or service account's permissions), an `org:admin` access token, or a Console Admin API key. The requirement comes from the Claude Admin API, whose authentication rules govern the Rate Limits API.